**I've never written an interview guide in my life. If I connect Perspective AI to Claude, how much of the study setup do I have to do myself?**

Your starting job is to describe the question you need answered. From that description, Claude can use the Perspective AI connector to design the study, write the interview guide for the AI-moderated conversations, set the structured fields to capture, and launch it. Structured fields are the data points recorded alongside what participants say. For example, you might tell Claude that you want to know why recent subscribers cancelled, and Claude can take that question through design, guide, fields and launch.